While building a real-estate listing assistant, an engineer keeps several terminal tabs open. In one she signs in as an admin to adjust workload access. Later she notices that `ant profile list` in a different tab shows the asterisk beside `admin`.

This is expected. Running `ant auth login --profile admin --admin` makes `admin` the active profile of the `ant` CLI, and other shells share that setting. Until she switches back, clients in those tabs that use the active profile can run with the `org:admin` scope, which reaches the whole organization and not one workspace.

Switching profiles alone doesn't reset the sign-in tab. Where `ANTHROPIC_AUTH_TOKEN` is exported and `ANTHROPIC_API_KEY` is unset, the Claude SDK and the `ant` CLI send that token on every call, whichever profile is active. She should reserve one shell for administration and afterward undo what the sign-in changed, the active profile included.